A plant person who is told a dashboard was refreshed will stop checking it, which makes a false claim harmful. For that reason the Claude for Manufacturing plugin ties the claim to evidence: a URL returned by the publish call during the current run. Without that URL, a skill must describe the page as offered rather than updated. Sharing is left to the user as well, so skills neither share a dashboard nor describe it as shared. These requirements are part of the plugin's `command-center.md` rules.